After raising Claude Fable 5.2 from `medium` to `high` partway through a conversation, later turns stay at `high` until you change the level again. That is how per-message effort behaves, the beta feature (header `mid-conversation-output-config-2026-07-01`) for adjusting how much the model thinks mid-conversation while preserving the prompt cache. If your platform doesn't have per-message effort, the remaining route is a different top-level `effort` value on the next request, with the drawback that cached messages can be invalidated.